An astronomy club's observing planner fetches telescope coordinates the moment the agent requests them. Just afterward, the session reports that it is waiting on that same request, and the developer suspects that the first reply was lost.

This is expected in Claude Managed Agents (beta). For an allowed call, you can send the `user.custom_tool_result` as soon as the `agent.custom_tool_use` event arrives, without waiting for the session to go idle. In a session without async tools, the early reply doesn't suppress the idle notice: the session still emits `session.status_idle` with a `requires_action` stop reason for that call.

The client can ignore that idle event. Resending achieves nothing, since the server accepts a second result for the same call but the result has no effect. The planner needs neither retry code nor a second trip to the telescope.